A QA lead has been handed a comparison of two code ports and distrusts it. Comparisons like this, in his experience, drown in whitespace noise or quote outputs that someone only guessed at.

The run1-toml difference report, in Anthropic's code-migration-kit-with-claude-code repository, stated how it handled both worries when it compared two TypeScript translations of toml 0.10.2's `encoder.py`. Translation A followed the rulebook; Translation B was a scratch baseline. Both were prettier-normalized before comparison, and two kinds of difference were excluded: naming convention (B used camelCase) and pure formatting. For behavior, the report verified its claims by executing the Python original and a faithful extraction of Translation A's string logic. In its words, "outputs quoted are actual, not predicted." The execution it describes covers Python and A's extracted logic.